Seller approval comes before any write that follows a report on account and champion changes. The seller picks the rows and approves the content, and nothing else is written. Once the writes are done, the seller is told what went through and which items were rejected, each with its reason. These instructions to Claude appear in the final step of the watchlist skill in the Common Room plugin.